**Avoiding Class 7 mismatches created out of nothing**

Class 7, one of eight classes used for keys that fail to match, can be produced artificially when connector data spans more dates than the export files do. The safeguard in Claude for Manufacturing is to hold the connector pull to the window that the file exports cover. That applies to the ERP, whether NetSuite or Infor M3, and to any live connector for the CMMS, the maintenance system. The data-consolidate skill does this in its third step, Pull connector data.